**Q: In Anthropic's TypeScript SDK, are the request fields camelCase like most JavaScript libraries? I'm writing my first Claude call from memory.**

Not for the token field: it is spelled `max_tokens`, with an underscore, just as in the raw Messages API JSON. A first call imports the default export from `@anthropic-ai/sdk`, constructs the client with `new Anthropic()`, and awaits `client.messages.create` with one object holding `model`, `max_tokens` and `messages`.

```typescript
import Anthropic from "@anthropic-ai/sdk";

const client = new Anthropic();

const message = await client.messages.create({
  model: "claude-opus-5-6",
  max_tokens: 1000,
  messages: [{ role: "user", content: "Suggest five names for a weather app." }]
});
```

The model is given as the string `"claude-opus-5-6"`, and each entry in `messages` has a `role` and `content`. The constructor is empty because the SDK uses `ANTHROPIC_API_KEY` if it is set, and otherwise your `ant auth login` credentials.